**Routing tickets on a strict tool's enum argument: is `==` safe?**

*Python service, Claude Opus 5.5. The tool has `strict: true` and a `queue` enum.*

A plain `==` can miss. Structured outputs on Claude 5.5 and earlier models, such as Opus 5.5, doesn't guarantee the capitalization of string `enum` or `const` values, and that holds for strict tool use as much as for JSON outputs. Compare case-insensitively and map the result to your own spelling:

```python
QUEUES = ["Billing issue", "Login problem"]
by_lower = {q.lower(): q for q in QUEUES}

def canonical(value):
    return by_lower[value.lower()]
```

With this, `"Billing Issue"` resolves to `"Billing issue"`. Also keep values that differ only in capitalization out of the schema, since a case-insensitive comparison can't tell them apart.